A game studio keeps a workspace on Claude Platform on AWS purely for live character dialogue. The lead developer decides that it must never hold uploaded files or bulk jobs, and wants every related operation closed off.

Denying the two creation actions in AWS IAM blocks creation only. A complete lockdown also lists the other file and batch actions, for nine in total:

```json
{
  "Version": "2012-10-17",
  "Statement": [
    {
      "Effect": "Deny",
      "Action": [
        "aws-external-anthropic:CreateFile",
        "aws-external-anthropic:GetFile",
        "aws-external-anthropic:ListFiles",
        "aws-external-anthropic:DeleteFile",
        "aws-external-anthropic:CreateBatchInference",
        "aws-external-anthropic:GetBatchInference",
        "aws-external-anthropic:ListBatchInferences",
        "aws-external-anthropic:CancelBatchInference",
        "aws-external-anthropic:DeleteBatchInference"
      ],
      "Resource": "arn:aws:aws-external-anthropic:us-west-2:123456789012:workspace/wrkspc_01AbCdEf23GhIj"
    }
  ]
}
```

The studio replaces the example ARN with its own workspace ARN. Synchronous inference through `POST /v1/messages` uses `CreateInference`, which is absent from the list, so dialogue keeps working as long as an Allow policy such as `AnthropicInferenceAccess` is attached alongside this one.